# Side by side: one Messages request in raw HTTP, cURL and Python

Suppose a developer holds a Developer API key from the Claude Console, scoped to the organization, and has set it in `ANTHROPIC_API_KEY`. Each tool needs the key and a workspace, and each takes them differently.

**Raw HTTP.** The key is written after `Bearer`, and the `anthropic-workspace-id` header names the workspace:

```http
POST /v1/messages
Authorization: Bearer YOUR_API_KEY
anthropic-version: 2026-10-21
content-type: application/json
anthropic-workspace-id: wrkspc_01AbCdEfGhJkLmNpQrStUvWx
```

**cURL copied from the Claude Platform docs.** A sample built on CLI sign-in sends `Authorization: Bearer $(ant auth print-credentials --access-token)`, which has to become `Authorization: Bearer $ANTHROPIC_API_KEY`. A sample that sends `x-api-key` reads the variable as it stands. Both kinds still need the workspace header for this key.

**Python SDK.** The SDK reads `ANTHROPIC_API_KEY` from the environment, as the CLI does, so only the workspace is spelled out:

```python
client = Anthropic()

message = client.messages.create(
    model="claude-opus-5-6",
    max_tokens=1024,
    messages=[{"role": "user", "content": "Hello, Claude"}],
    extra_headers={"anthropic-workspace-id": "wrkspc_01AbCdEfGhJkLmNpQrStUvWx"},
)
print(message.content)
```

Writing `Anthropic(default_headers={"anthropic-workspace-id": "wrkspc_01AbCdEfGhJkLmNpQrStUvWx"})` moves the header to the client, which then sends it with all of its requests.

**When the header causes a failure.** The status code identifies the problem in any of the three forms:

| Status and type | Cause |
| --- | --- |
| 400 `invalid_request_error` | The value is not a valid workspace ID, or an organization-scoped key sent no header. |
| 404 `not_found_error` | The workspace is outside the key's reach. |
| 403 `permission_error` | The key owner's role in that workspace doesn't allow the request. |